When an agent seems to have seen only a portion of a lengthy tool output, the stored copy and the model's view may differ. Storage on a self-hosted Claude Managed Agents server goes up to 8 MiB for a result from a Model Context Protocol (MCP) server, while the model might be reading less than what was kept. The reason is that self-hosted Claude Managed Agents shortens long MCP results.